Porting a tool-using Claude agent between languages can change who runs the loop. Moving among C#, Go, Java, PHP, Python, Ruby and TypeScript keeps access to automated handling of API calls, tool execution and result delivery through the beta tool runner. One destination lacks that helper, so the ported agent must send requests, run the functions and return results in its own code. That destination is the Rust SDK, where the manual agentic loop is the way to build the agent.